**Tools, messages, results, content: finding each beta type for Claude async tools**

Four things carry type annotations in a loop that sends slow tool results later through the Messages API. Once a beta feature moves the loop to `client.beta.messages.create`, each takes a beta name. The Python SDK names come from `anthropic.types.beta`.

| What is typed | Python | TypeScript |
| --- | --- | --- |
| Entry in `tools` | `BetaToolUnionParam` | `Anthropic.Beta.BetaToolUnion` |
| Message | `BetaMessageParam` | `Anthropic.Beta.BetaMessageParam` |
| Tool result | `BetaToolResultBlockParam` | `Anthropic.Beta.BetaToolResultBlockParam` |
| Response content block | `BetaContentBlock` | `Anthropic.Beta.BetaContentBlock` |

A loop with no beta feature keeps the standard types.